**Q: What operations exist for project documents in Anthropic's Compliance API? I'd like to skip the body when I only need metadata.**

There are three, all addressed by `{document_id}`:

```
GET    /v1/compliance/apps/projects/documents/{document_id}
GET    /v1/compliance/apps/projects/documents/{document_id}/metadata
DELETE /v1/compliance/apps/projects/documents/{document_id}
```

The plain GET, titled "Get project document content", returns detailed information for the document. For metadata without the content body, call the `/metadata` sub-path. The DELETE removes a project document for compliance purposes. None of the three paths includes a `{project_id}`; the document identifier is the only placeholder.